A research division has its own Claude Console organization, linked under a parent company's organization. Its developer learns that the parent's Compliance API is off and expects the division's monitoring script to fail everywhere. Some calls succeed anyway, and he wonders whether something is misconfigured.

The general rule on Claude Platform is that every Compliance API endpoint returns a 400 `invalid_request_error` with the message `Compliance API is not enabled for this organization` while the API is off for the key's organization or parent organization.

A linked Claude Console organization with Enterprise Frontier Safeguards is the exception. For such an organization, a specific set of endpoints continues to work while the parent's Compliance API is turned off. If the division's organization meets that description, the successful calls are expected. The exception covers only that set, so the script should still handle the not-enabled error.